A download/open chip is the display that a hillclimb eval report (claude-api skill, state schema v2) gives to two types of artifact. One type is a link. The other is any format with no dedicated type, with docx and pptx as examples. In the `kind` field of an `Attachment`, the object describing an artifact in `state.json`, the link is written `url` and the leftover formats are written `file`.

```json
{ "kind": "file", "ref": "inputs/brief.docx", "alt": "Project brief" }
```